`web_fetch_20250910`, the basic version of the Claude API's web fetch tool, is eligible for Zero Data Retention (ZDR), and so is its search counterpart, `web_search_20250305`. Both are server tools, which means Anthropic runs them. The eligibility has a limit for web fetch: when Claude fetches content from a site, that site's publisher might retain any parameters passed in the URL, even though the tool is configured in a ZDR-eligible way.